Ticket routing with Claude is a kind of classification task. Claude is given the content of a customer support ticket, analyzes it, and places the ticket in one of the categories defined ahead of time. Those categories can be based on the type of issue, its urgency, the expertise needed to handle it, or other factors relevant to the support team.